On an older install of Claude Code, a freelance developer saw Claude report that a message to her other session had been sent, yet that session never acted on it. She suspected her own prompts.

The version may explain it. Before v2.1.235, Claude Code reported an oversized cross-session message (one sent to another session on the same machine) as sent, while the receiving session dropped it unread. Before v2.1.236, the same thing happened to sends in a rapid burst that exceeded the recipient's rate limit.

From those versions on, Claude Code refuses such sends and says so in the sending session's tool result. An oversized message produces `Message too large for cross-session delivery`, and an excessive burst produces `Too many messages to this session just now`.